**Q: The customer sent written specs but no drawing. If I override as the estimator, quote-build will give me a firm price, won't it?**

It will not. The quote-build skill in the Claude for Manufacturing plugin calls this case path A, text specs only, and its rule is "A ROM, never a firm quote". An override does not make it firm. The result is worded differently in the two documents. The internal cost-basis sheet marks it ROM. The customer document presents it as a budgetary estimate and says nothing about method. The skill points to the *Path A* part of `reference/hours-ladder.md` for the detail.